The head of engineering at an online retailer hears that agents could be chosen apart from the company's cloud, and he objects: the sales data has to get to a model somehow, so surely everything must sit with one provider.

Quantium's Justin Spratt granted the first half of that objection in a Q&A with Anthropic about Claude Enterprise. "Your data has to hit a model to produce value," he said. But he added that interoperability between the hyperscalers, the large cloud providers, is real. He reported that the more sophisticated digital-native customers Quantium works with treat the agent layer as a separable choice. By his account, then, the need to bring data to a model does not force the agent decision and the infrastructure decision to be made as one. Quantium, an Australian AI and data analytics company, designs, builds and deploys AI agents for large enterprise clients.